A coding agent is upgrading the Claude client inside a florist's bouquet-card writer, working from an upgrade guide. Partway through, it notices that the SDK's own repository describes one of the changes differently, and it has to pick one account to act on.

For the move from 0.x to 1.x of `anthropic`, the Python SDK for the Claude API, the authoritative change list is `MIGRATION.md` in the SDK repository. Where an upgrade guide and `MIGRATION.md` disagree about what changed, the agent follows `MIGRATION.md`.

Two habits go with that rule. The file is worth fetching whenever that is possible, so conflicts can be spotted at all. And when it overrides the guide, the upgrade report says so, which lets the florist's developer see why an edit departs from the guide's steps.